# Worked example: moving a classifier from Claude Haiku 4.5 to Claude Haiku 5.5

A support team sorts tickets with Claude Haiku 4.5 on the Claude API, using API version `2023-06-01`. Two request variants exist. The careful variant sets a thinking budget:

```json
{"thinking": {"type": "enabled", "budget_tokens": 2000}}
```

The quick variant sets `top_k` and ends with a prefill, an assistant message that starts the answer for the model:

```json
{
  "top_k": 5,
  "messages": [
    {"role": "user", "content": "Classify: my invoice is wrong."},
    {"role": "assistant", "content": "Category:"}
  ]
}
```

Claude Haiku 4.5 accepts `budget_tokens` and prefill on every API version, and it accepts sampling parameters on `2023-06-01` only. Claude Haiku 5.5 returns 400 for the budget, for the prefill and for any `top_k`. A non-default `temperature` or `top_p` fails as well, and on API version `2026-10-21` any value of the three fails. The team deletes the budget, the prefill and `top_k`.

For the quick variant they then turn thinking off:

```json
{
  "thinking": {"type": "disabled"},
  "output_config": {"effort": "low"}
}
```

Claude Haiku 5.5 accepts this because effort is at or below `high`. Pairing `disabled` with `xhigh` or `max` would return 400, and so would changing effort per message while thinking is off.

Two more items come up during the move. Someone proposes a `fallbacks` list, which Claude Haiku 5.5 answers with 400 because it has no server-side fallback. A sibling service declares a `tools` entry of type `computer_20250124`; on the Claude API and Google Cloud, Claude Haiku 5.5 refuses it, so the entry becomes `computer_toolset_20260801`.